# Worked example: downloading a plugin from a child organization

A company runs several linked Claude Enterprise organizations under one parent. An administrator wants the `.zip` of a plugin that a member of one child organization keeps in a personal marketplace, and uses the Download Plugin Version Archive endpoint of Anthropic's Plugins API.

**The key.** The endpoint takes an Admin API key scoped to `read:plugins` or `read:org_audit`, or a Compliance Access Key scoped to `read:compliance_org_data`; that last scope works only while the Compliance API is enabled. Reaching into a child organization narrows the choice to a `read:org_audit` or `read:compliance_org_data` key created for all of the parent's linked organizations. The administrator uses an Admin API key with `read:org_audit` created that way, which can download personal-marketplace archives in any child that has access to the Plugins API.

**The request.** The child goes in the `organization_id` query parameter:

```bash
curl "https://api.anthropic.com/v1/organizations/plugins/$PLUGIN_ID/versions/$VERSION/content?organization_id=$ORG_ID" \
    -H 'anthropic-version: 2026-10-21' \
    -H "Authorization: Bearer $ANTHROPIC_API_KEY"
```

`ORG_ID` may hold the child's UUID or its `org_`-prefixed ID. Typing the organization's display name there would return a 400, since it is neither form. A 404 would come back for an organization outside the key's parent, or for one where the Plugins API is not available.

**Afterward.** Because the plugin sits in a member's personal marketplace, the Compliance API activity feed may show a `claude_plugin_archive_accessed` event identifying the key, plugin, version and member. That happens only while activity events are captured for the plugin's organization, and it is not guaranteed even then. The administrator receives the files in either case.